Starting from the cause, you can predict four Claude API errors that are not retryable. A request beyond the size limits gets 413 `request_too_large`. An endpoint the API does not know, or a model that is missing or unavailable to the organization, gets 404 `not_found_error`. An operation that the credential may not perform gets 403 `permission_error`. Trouble with billing or payment gets 402 `billing_error`.